**Conspicuousness and consent for auto-conversion terms**

Auto-conversion terms call for research on two points: how conspicuous the terms must be and what consent is required. These questions come up when marketing copy promotes a free trial, an auto-renewal or a negative option offer. In Anthropic's claude-for-legal repository, Claude is told to find the requirements that are current on both points, under the instructions of the product-legal skill named marketing-claims-review.